`amount` is the field to use when charging departments from a Usage and Cost Analytics API cost report, such as the beta report by claude.ai project and project tag for Claude Enterprise organizations. It holds the cost after discounts and before any credits, and it might not match your invoice. The value is a decimal string in cents, the same format that `list_amount` uses. An `amount` of `"86400.000000"` therefore equals $864.00 USD.